Cross-plugin checks and Local rules and jurisdiction are the last two parts of a guide written by `/legal-clinic:build-guide`, from the legal-clinic plugin in Anthropic's claude-for-legal repository. The first is a three-column table of skills from other plugins that students may use under supervision:

```markdown
| Skill | When students use it | Supervision wrapper |
|---|---|---|
| [plugin:skill] | [situation] | [wrapper] |
```

The second names the courts, either from CLAUDE.md or additional courts for the practice area, and lists pointers to local rules and forms specific to that practice area.